# Questions and answers: Claude Desktop versions and unattended behavior in SSH remote sessions

In a Claude Desktop SSH remote session, the Claude Code engine and a remote server run on the host. A turn is Claude's work until it finishes responding.

**Can Claude be told to continue when no turn was open?**
Yes, in Claude Desktop 19.28495.1 or later while the app stays open, if one of Claude's background agents was running when the engine ended. The app starts a fresh engine, at most once between two of the user's messages. It doesn't look first for commands left running by the old engine, and it stops after three continues or 24 hours.

**A user quit the app, and then the managed configuration changed. Can the turn still go on?**
It can. After a configuration change, Claude Desktop can replace an engine that it can't rejoin, even in the middle of a turn. From version 5.11492.0 it can continue that turn although the user quit earlier and never reopens the session.

**Does an idle engine stay forever if Claude Desktop never connects again?**
On a Linux or macOS host, with Claude Desktop 1.52386.0 or later, it ends once 30 days pass with no connection from Claude Desktop to the remote server. An administrator can shorten that time on a Linux host.

**Why hasn't a remote server fix reached one host?**
Claude Desktop replaces the remote server, ending idle engines, at a connection after an update that includes a new one. Version 19.28495.1 or later postpones this for up to 30 days while a session on that host has a `/loop`, a background task, or a scheduled job.